**Q: "Be specific with Claude" is advice I hear constantly. What does it mean in practice?**

In practice it comes down to two main approaches. The first is quality guidelines, a list of qualities the output should have. For a short story, that list might include "keep under 1,000 words" and "include at least one supporting character."

The second is process steps, which are specific steps for the model to follow. For a story about a hidden talent, the steps might begin with "brainstorm 3 talents that would create dramatic tension" and then "pick the most interesting talent."

You don't have to choose between them. Professional applications often use both together, so a single prompt to Claude can carry a list of output qualities and a sequence of steps.